# Team Memo: When We Mark Cache Blocks by Hand

**To:** Engineers working on our Claude API integration (Python SDK)
**Subject:** Manual cache control and cache lifetime

Prompt caching, which lowers the cost of large context, can be enabled in two ways. Our default is automatic caching, the recommended approach: one top-level `cache_control` parameter on the request. Reach for manual cache control, where `cache_control` sits on specific content blocks, when you need fine-grained control over what is marked.

**Where the key goes.** In manual mode, `cache_control` lives inside the block, as a sibling of `type` and `text`. To mark a system prompt, write `system` as a list of blocks rather than a string.

**How long an entry lives.** The time-to-live (TTL) comes from the `cache_control` value. Leaving out `ttl` yields the 5-minute default. Including `"ttl": "1h"` yields 1 hour.

Our helper exposes both lifetimes:

```python
import anthropic

client = anthropic.Anthropic()

def ask(document_prompt, question, long_lived=False):
    if long_lived:
        marker = {"type": "ephemeral", "ttl": "1h"}  # 1 hour
    else:
        marker = {"type": "ephemeral"}  # default: 5 minutes
    return client.messages.create(
        model="claude-opus-5-6",
        max_tokens=16000,
        system=[{
            "type": "text",
            "text": document_prompt,
            "cache_control": marker
        }],
        messages=[{"role": "user", "content": question}]
    )

response = ask("You are an expert on this large document...", "Summarize the key points")
```

Notice that `"type": "ephemeral"` is present in both branches, and only the `ttl` key differs. Please pass a byte-identical `document_prompt` on each call, because the cache matches on the request prefix and a longer TTL does not change that rule.